**Q: What happens to my JSON format if Claude declines a request on safety grounds? Users type free text into my app, so it's bound to come up.**

The format may not hold. Claude API structured outputs constrain a response to the JSON schema you pass in `output_config.format`, and a response that finishes normally is valid and parseable. A safety refusal is an exception: the response carries `stop_reason: "refusal"`, and its output may not match your schema.

Give that stop reason its own branch ahead of the parser, so the app can show a message in place of the structured result. Parse only when `stop_reason` is `end_turn`, taking the JSON from the last `text` block of `content`.